**Q: What type sizes does the strip profile skill call for, and what happens when the text won't fit?**

The fsi-strip-profile skill in the investment-banking plugin of Anthropic's anthropics/financial-services repository gives Claude a font size table and says to use its exact values:

| Element | Size | Notes |
|---|---|---|
| Slide title | 24pt | Bold, company brand color |
| Quadrant headers | 14pt | Bold, with accent bar |
| Body/bullet text | 11pt | Regular weight |
| Table text | 10pt | 9pt for dense tables |
| Chart labels | 9pt | Keep labels short |
| Source/footer | 8pt | Bottom of slide |

When text overflows, the instruction is to reduce the font size by 1pt and re-render the slide. The skill marks that rule as critical.